Marguerite is on call for a property-management platform and wants a morning list of only the agent jobs that failed to start. So far she scrolls through every record and looks for trouble by eye. Claude Managed Agents (beta) can do the sorting: `GET /v1/deployment_runs`, which lists the runs produced by deployments, takes an optional boolean query parameter named `has_error`.

Setting it to true returns runs with a non-null `error`, meaning that creation of the session failed. Setting it to false returns runs with a non-null `session_id`, the successful ones. Leaving the parameter out returns all runs. Her morning check becomes one request:

```bash
curl "https://api.anthropic.com/v1/deployment_runs?has_error=true" \
    -H 'anthropic-version: 2026-10-21' \
    -H 'anthropic-beta: managed-agents-2026-04-01' \
    -H "Authorization: Bearer $ANTHROPIC_API_KEY"
```

For a count of successful starts, she sends `has_error=false` instead.